Who can use a custom Agent Skill after one developer uploads it programmatically? Every member of the workspace can, because distribution is scoped to the workspace and not to the person who uploaded it. The interface responsible is the Skills API, which also offers endpoints for versioning and managing Skills after upload. Teams using Claude Models on Google Cloud (Anthropic managed) should not assume the same rule, since sharing works differently there.